To override the rate limits for one rate-limit group in a Claude API workspace, or to clear an override already in place, send `POST /v1/organizations/workspaces/{workspace_id}/rate_limits/{rate_limit_id}`. That beta Organization endpoint is Set Workspace Rate Limits. To view the limits a workspace has, send `GET /v1/organizations/workspaces/{workspace_id}/rate_limits`, which is named List Workspace Rate Limits.